**First time running a Claude agent in production here, so forgive the basic question. Someone suggested Raindrop, someone else said Sentry. Can either take my traces, and what's each for?**

Both can. Raindrop and Sentry are Anthropic partners that receive OpenTelemetry traces of Claude requests. Raindrop provides agent monitoring and simulations. Sentry is for debugging broken code and misbehaving agents. Since you're new to this: a trace is the full record of one request through your system, and each step in it, such as a model request or a tool use, is a span. To start producing traces, set up SDK tracing in your code with the Anthropic SDK, set up API tracing by adding a destination in the Claude Console or with the Admin API, or do both.